Users of Claude Desktop on 3P who are asked to sign in again whenever their token expires may be affected by a custom scope list. In ID-token mode (`bearerTokenType` left at its default, `id_token`), `offline_access` is not appended to a list written by the administrator, so it has to be typed in. With no list configured, the browser sign-in asks for `openid profile email offline_access`. The space-separated list is the `scopes` attribute of `inferenceIdpOidc`, available since version 2.7032.0:

```json
{
  "inferenceIdpOidc": {
    "clientId": "<client-id>",
    "issuer": "https://<issuer-host>",
    "scopes": "openid profile email offline_access"
  }
}
```